**Q: Blank plugin setting. How do I fall back to a default?**

Test for an empty string or the word `null`, then assign the default. The plugin-settings parsing guide from the plugin-dev toolkit (anthropics/claude-plugins-official) says to handle missing or empty fields in a Claude Code plugin's `.claude/plugin-name.local.md` file, and it shows three empty forms:

```yaml
field1:
field2: ""
field3: null
```

Its parsing example reads `field1` from the YAML frontmatter, the block between the `---` markers, and gets an empty string:

```bash
FRONTMATTER=$(sed -n '/^---$/,/^---$/{ /^---$/d; p; }' "$FILE")
VALUE=$(echo "$FRONTMATTER" | grep '^field1:' | sed 's/field1: *//')

if [[ -z "$VALUE" ]] || [[ "$VALUE" == "null" ]]; then
  VALUE="default"
fi
```

The `-z` test catches the empty string, and the comparison with `"null"` catches a field explicitly set to null.